agri-mcp.tcit.cl, the Claude marketplace connector for the AGRI farm-management platform, covers inventory and purchasing work. With it, Claude can check stock and adjust inventory, issue goods receipts and consumption slips, and raise and authorize purchase orders and invoices. All of this takes place inside the user's AGRI environment and is limited to the permissions and tenant of the connected user.